`json.dumps(..., indent=2)`, placed inside a Python f-string, is how the Claude Cookbook notebook "Claude Skills for financial applications" (October 15, 2025) puts structured data into a prompt for Anthropic's `xlsx` (Excel) Skill. Before serializing, a comprehension trims each quarterly record to five fields: quarter, revenue, gross_margin, customer_count and churn_rate. This expression is embedded in the prompt:

```python
json.dumps(
    [
        {
            k: v
            for k, v in q.items()
            if k in ["quarter", "revenue", "gross_margin", "customer_count", "churn_rate"]
        }
        for q in quarterly_metrics["quarters"]
    ],
    indent=2,
)
```